**Q: If I set `allowManagedHooksOnly` to `true`, our company's own plugins keep their hooks, correct? I only want to block hooks from repos and users.**

They don't keep them. Claude Desktop v20.24353.0 (2027-01-05) added `allowManagedHooksOnly` to Setup for third-party (3P) deployments, and `true` stops hooks from repositories, users, skills and every plugin, your organization's own plugins included. It has a second effect as well: it turns off `/goal`.

One exception applies. On a device that has Claude Code managed settings, sessions follow those settings instead of this value in Setup. The release also told administrators to update Linux devices before deploying any new setting.